**`quote-build` on a customer counter**

The `quote-build` skill in Claude for Manufacturing handles a counter, the case where a customer comes back on price, by revising the existing quote in place. It tells Claude to keep a change record that preserves what changed and why. Two actions are ruled out: creating a second quote and reopening CAD.